Ravi, an IT coordinator at a nonprofit, has a finished vendor spreadsheet from Claude, but his CFO wants a written recommendation, and Ravi has been staring at a blank document. He can stay in the same conversation and send a follow-up prompt asking Claude for a decision memo. Claude synthesizes the comparison data into a recommendation document that can be shared with a CFO or team, which spares him the manual write-up. His prompt should ask for four things: the cost comparison, why the recommended vendor fits better than the alternatives, what the organization gives up by not choosing the others, and what to negotiate before signing. He can also request professional formatting and tables or charts, if needed.